**How can my Python code tell that Claude wants a function run, and where are the arguments? Do I parse them out of the reply text?**

No text parsing is needed. When your Claude API request includes a `tools` array and the model (`claude-opus-5-6` in this setup) determines that a tool call is needed, the response arrives with `stop_reason: "tool_use"`. Its content holds a `tool_use` block with three things: the tool's name, a unique `id` for that call, and the structured `input`, meaning the arguments that your tool's `input_schema` describes. Given a `response` from `client.messages.create()` in the Python SDK:

```python
if response.stop_reason == "tool_use":
    for block in response.content:
        if block.type == "tool_use":
            print(block.name, block.id, block.input)
```

Keep the `id`, because your code quotes it when returning the tool's result.